**Who must support `server/discover`**

In the Model Context Protocol (MCP) design set out by SEP-2575 (created 2025-06-18), `server/discover` is the RPC through which a server reports its versions and capabilities. The obligation is one-sided. Servers MUST implement it. Clients MAY call it but have no duty to do so, and they may invoke any other RPC without a discovery call beforehand. SEP-2575 is a Final proposal kept as a historical record, and the current MCP specification takes precedence where the two differ.